Whenever your back end obtains a new OAuth access token for a customer, a sandboxed agent working for that customer needs a copy. In Linked billing, which belongs to the Claude Platform OAuth beta, moving it there is the developer's job: the back end sends the token over a channel the developer has built. The back end's part is the sending, and the writing is done by code inside the sandbox. That code runs as the agent's user and saves the token to the credentials file.